**Who can reach a file on a self-hosted Claude Managed Agents server**

The Files API lets clients upload an image or document once and show it to an agent by its ID. On a self-hosted Claude Managed Agents server it is in preview, and it stays off until the operator provides a file store: a bucket or, for servers on one host, a directory. Once it is on, the caller's role decides which files that caller can reach.

| Caller | Files within reach |
|---|---|
| Administrators | Every file |
| The server API key | Every file |
| People with the `developer` role | Their own uploads, plus files of sessions they can read |
| People with the `user` role | Their own uploads, plus files of sessions they can read |

A person with the `developer` role therefore has the same file scope as a person with the `user` role. Neither reaches a colleague's upload unless it is a file of a session that they can read.

Some deployments use their own authorization service. Such a service has to carry rules for the `file:` family of actions, which includes `file:get` and `file:attach`.

Code that runs inside a session is a further party to consider, and on Docker Compose it affects how a bucket is set up. If the server reached its bucket through the host's cloud role, session code could take that role, and every file would be within its reach. For this reason a bucket on Docker Compose needs a credential of its own, which the operator passes to the server in place of the host's role.